The quick start for the Anthropic Java SDK runs in four steps. `AnthropicOkHttpClient.fromEnv()` creates the client, `MessageCreateParams.builder()` describes the request, `client.messages().create(params)` sends it, and a loop over `message.content()` reads the text of the returned `Message`. The `IO.println` call is the JDK 25 style; earlier JDKs use `System.out.println`.

```java
AnthropicClient client = AnthropicOkHttpClient.fromEnv();

MessageCreateParams params = MessageCreateParams.builder()
    .maxTokens(1024L)
    .addUserMessage("Hello, Claude")
    .model(Model.CLAUDE_OPUS_5_6)
    .build();

Message message = client.messages().create(params);

message.content().forEach(contentBlock ->
    contentBlock.text().ifPresent(textBlock -> IO.println(textBlock.text())));
```